An escape-room designer uses a multiagent Claude Managed Agents session in which a coordinator delegates puzzles to subagents, each in its own thread. The app adds a "puzzle writer" card for every new-thread webhook, and an extra card with no puzzle keeps appearing.

`session.thread_created` has two triggers: the coordinator opened a new subagent thread, or the session's advisor is being consulted. Counting it as one subagent per event overcounts whenever the advisor is used.

The other two thread webhooks apply to child threads only. `session.thread_idled` means a subagent thread is waiting for input or has paused because the session reached its budget cap. `session.thread_terminated` means a child completed its work or the thread was archived. For the primary thread's end, the app needs `session.status_terminated`.